**`C0123456789` or `slch_…`: sorting out Claude Tag IDs in Terraform**

*A confused user writes:* I figured the channel ID from Slack works everywhere in Claude Tag's Terraform config, imports included. Is that wrong?

*Answer:* Yes. Two ID families are involved, and each has its own places.

Slack's own IDs, such as workspace `T01ABCD2EFG` or channel `C0123456789`, go in the `slack` attribute of a channel resource and in `find_one_by` on the workspace data source.

Claude Tag's IDs start with `slch_` for channels and `slws_` for workspaces. These are what `import` blocks take, and the `slws_` ID is also the `id` of an `anthropic_beta_claude_tag_slack_workspace` resource. An `slch_` ID is not Slack's channel ID, so look it up before importing. The Claude Tag API is in beta for Claude Enterprise organizations only.